Two usage analyses at a game studio show different totals. Hana, the engineering director, suspects that one looked only at coding work and that the two covered different weeks.

She can check both guesses in the Compliance API. Each analysis is a Smart Report, an aggregate analysis of the organization's usage over a date range. `GET /v1/compliance/activities` returns a `claude_insights_report_triggered` activity for it. The `products` array lists the product surfaces the report was scoped to, for example "chat", "cc" for Claude Code, or "cowork". An empty array means the report covers all products. `start_date` and `end_date` give the first and last day of the covered range as ISO 8601 dates, when a range was specified.

```json
{
  "report_id": "insr_01HX...",
  "products": ["cc"],
  "start_date": "2025-03-01",
  "end_date": "2025-03-31"
}
```

This excerpt describes a Claude Code report covering March. Hana compares these three fields across both reports.